A media buyer for a small skincare shop wants to study a rival's ads, but the competitor library she uses has never heard of that rival. She works with the QuickDesign CLI (`@quickdesign/cli`), whose plugin is in the anthropics/claude-plugins-community repository, and its competitor ad library is called Spy Brands. A brand missing from Spy Brands is registered with one command, where `<facebook-input>` identifies the brand's Facebook page:

```bash
quickdesign spy add <facebook-input> --human
```

The add costs 0 credits, because the work is a server-side Meta API call. It takes about 10 seconds, since the Meta Ad Library scrape blocks the response until the first batch of ads is fetched. During the wait the CLI prints a one-line "fetching first ads" notice to stderr, and it does so even in auto mode, so she can see what is happening.